While tidying group memberships at an architecture practice, Priya spots a studio lead she cut off from running Claude usage reports last week. He is still listed in the group for people who run those reports, and she wonders whether the removal failed.

The explanation lies in how Claude Enterprise handles delegated access to smart reports, which lets non-admins report on assigned teams. Saving the first delegate creates a group named **Smart Reports delegates** and an automatic custom role of the same name assigned to it. Clicking **Remove** on a person's row in **Manage access** takes them out of that group only when the group is used solely by the automatic role.

If the group is also used by anything else, the person stays in it. Priya then finishes the job by hand: she opens **Organization settings > Groups** and removes him from **Smart Reports delegates**.